A developer looking for Zoom's core documentation on Virtual Agent for iOS has four pages to read, each under https://developers.zoom.us/docs/virtual-agent/ios/. The paths are `get-started/`, `integration-scenarios/`, `javascript-events/` and `resources/`, covering getting started, integration scenarios, JavaScript events and resources. These four links are collected in `ios-reference-map.md`, the iOS reference map for the Virtual Agent skill in the Zoom plugin, a partner-built Claude plugin in the GitHub repository anthropics/knowledge-work-plugins.